Priya builds the login service at a logistics company. Claude needs to call the shipment APIs from Slack, and she has to know what request her token endpoint will receive.

Claude Tag's authorization server connection fits, because her company runs the OAuth 2.0 server that issues tokens for those APIs. Claude trades a short-lived identity token for an access token using a standard JWT bearer grant (RFC 7523). The request is an HTTPS `POST` to the token endpoint with `Content-Type: application/x-www-form-urlencoded` and `Accept: application/json`. The form body is:

```text
grant_type=urn:ietf:params:oauth:grant-type:jwt-bearer&assertion=<identity token>[&resource=<resource>][&scope=<scopes>]
```

The bracketed fields are optional. `resource` (RFC 8707) and `scope` arrive only if they were set when the server was connected, so Priya's parser must handle a body that holds just `grant_type` and `assertion`.